A folder like `node_modules` takes a lot of disk space if every git worktree in Claude Code holds its own duplicate. Each worktree can instead point to the main repository's copy through a symlink. To set that up, add `symlinkDirectories` beside `sparsePaths` (the directories each worktree checks out) inside the `worktree` key of `.claude/settings.json`:

```json
{
  "worktree": {
    "sparsePaths": [".claude", "packages/api", "packages/shared"],
    "symlinkDirectories": ["node_modules"]
  }
}
```